**Troubleshooting: agent deployment events are missing from a compliance feed report**

These entries apply to reports built on the Claude API endpoint `GET /v1/compliance/activities`, which lists compliance activities and can filter them by type with `activity_types[]`.

*Symptom: the report shows pauses but never shows a deployment resuming.*
Check the type name. Resuming an agent deployment on the API platform is recorded as `platform_agent_deployment_unpaused`. It pairs with `platform_agent_deployment_paused`, the record of a pause. Code that looks for the word "resumed" in the type value will not match it.

*Symptom: a deployment was archived, but the deletion report is empty.*
Archiving and deleting are two distinct activity types. An archive produces `platform_agent_deployment_archived`. A deletion from the API platform produces `platform_agent_deployment_deleted`. A filter on one of them does not return the other, so include both when the report should cover both actions.

*Symptom: a deployment's history has gaps.*
Compare the filter with the full set of seven lifecycle types:

- `platform_agent_deployment_created`
- `platform_agent_deployment_updated`
- `platform_agent_deployment_archived`
- `platform_agent_deployment_deleted`
- `platform_agent_deployment_paused`
- `platform_agent_deployment_unpaused`
- `platform_agent_deployment_run_triggered`

Any type left out of `activity_types[]` is absent from the results.

*Symptom: the filter is complete, yet events still seem to be missing.*
The client may stop paging too early. A page with fewer than `limit` activities is not necessarily the last page. Continue until `has_more` is `false`.